A startup's technical cofounder needs a whole backend for accounts and sign-ins built from scratch. Her notes are one long paragraph, and she wants a better way to organize a request this large.

The appendix of Anthropic's guide "Scaling agentic coding across your organization" includes a "well-structured prompt example" for this kind of job. It starts with the task for Claude Code:

```
claude-code --task "Build a complete REST API for user management with authentication, validation, and comprehensive testing"
```

Project requirements follow in labeled sections, among them tech stack, functional requirements, expected API endpoints and data model requirements. Further sections cover security, validation, error handling and response formats. Each kind of requirement gets its own heading, so the cofounder can sort her paragraph into the same sections and place them under her own task line.